`networkAcls.defaultAction` set to `"Deny"` is acceptable on an Azure Key Vault used for Claude's customer-managed encryption keys (CMEK), with two consequences. First, the vault's `networkAcls.ipRules` list must include Anthropic's outbound IP addresses. Second, your own `az keyvault key` commands, such as `az keyvault key create` and `az keyvault key set-attributes`, must be run from an address that the vault allows.